# Worked Example: A Zoom Meeting Lookup With an Optional Recording Step

The partner-built Zoom plugin in Anthropic's knowledge-work-plugins repository includes `authorization-patterns.md`, a reference of authorization patterns for a developer's own backend rather than Zoom's internal mechanisms. It gives this two-step chain of Zoom API calls:

```javascript
const meetingWithOptionalRecording = [
  {
    name: 'getMeeting',
    required: true,
    requiredScopes: ['meeting:read'],
    execute: async (token) => getMeetingDetails(meetingId, token)
  },
  {
    name: 'getRecordings',
    required: false, // Optional - won't fail chain
    requiredScopes: ['recording:read'],
    execute: async (token, prev) => {
      const meeting = prev.find(r => r.name === 'getMeeting').data;
      return getRecordings(meeting.uuid, token);
    }
  }
];
```

Each step lists its scopes, the OAuth permissions the token must carry. Three of the reference's best practices shape how a backend handles this chain.

First, the backend needs the token's scopes, which the reference's sample code reads like this:

```javascript
const tokenInfo = await getTokenInfo(accessToken);
const tokenScopes = tokenInfo.scope.split(' ');
```

The recommended practice of token caching says to cache this token info, which spares the backend repeated validation calls.

Second, suppose the token lacks `meeting:read`. The reference advises checking every permission before the chain starts and failing fast with an error that names the scopes required. Its sample message for a required operation does name them:

```javascript
throw new Error(`Missing required scopes for ${op.name}: ${op.requiredScopes.join(', ')}`);
```

Third, suppose the token has `meeting:read` but not `recording:read`. Here the reference recommends graceful degradation, which means skipping an optional step instead of failing the entire chain. Because `getRecordings` has `required: false`, the sample code logs a warning and records the step with `skipped: true` and `reason: 'insufficient_permissions'`, while the meeting details are still returned.